**Why does the page Claude designed for me look so plain?**

It works, nothing is broken, but the fonts and colors are the ones you see everywhere. Is that all it can do?

**Answer:** No. Claude can sometimes opt for more functional design choices: standard fonts, default colors and spacing that is merely adequate. To get more varied design output, try different prompting techniques. You can cite a quality benchmark such as "premium SaaS product," frame Claude as a domain expert, ask it to grade and refine its own work, or tell it what to avoid. Look at the first version, note what is missing, and prompt Claude for those improvements.